# Design note: one cache pattern for Claude Code status lines in Bash, Python and Node.js

A status line script supplies the text of the bar at the bottom of Claude Code, and it runs often while a session is active. Because `git status` or `git diff` can take a while, particularly in a large repository, the script should keep such results in a temp file and refresh them only from time to time. The design is the same in all three languages: name the file after the `session_id` in the JSON input, and call the cache stale when the file is missing or older than `CACHE_MAX_AGE` seconds.

**Bash** tests for the file with `-f`, then subtracts the modification time from `date +%s`. The Linux form of `stat` has to come before the macOS form:

```bash
cache_is_stale() {
    [ ! -f "$CACHE_FILE" ] || \
    [ $(($(date +%s) - $(stat -c %Y "$CACHE_FILE" 2>/dev/null || stat -f %m "$CACHE_FILE" 2>/dev/null || echo 0))) -gt $CACHE_MAX_AGE ]
}
```

**Python** places the file in the directory returned by `tempfile.gettempdir()`:

```python
session_id = data['session_id']
CACHE_FILE = os.path.join(tempfile.gettempdir(), f"statusline-git-cache-{session_id}")
```

A refresh is due when `not os.path.exists(CACHE_FILE)` holds or when `time.time() - os.path.getmtime(CACHE_FILE) > CACHE_MAX_AGE`.

**Node.js** uses `os.tmpdir()` for the location:

```javascript
const sessionId = data.session_id;
const CACHE_FILE = path.join(os.tmpdir(), `statusline-git-cache-${sessionId}`);
```

Its stale conditions are `!fs.existsSync(CACHE_FILE)` or `(Date.now() / 1000) - fs.statSync(CACHE_FILE).mtimeMs / 1000 > CACHE_MAX_AGE`. Both times are divided by 1000 so that the difference is in seconds, the unit of `CACHE_MAX_AGE`.